**Which usage query shows attribution coverage for user profiles, as Anthropic sees it?** *Exact parameters, please.*

Call the usage endpoint of the Usage and Cost Analytics API with `group_by[]=user_profile_id` and `limit=1000`, omit `time_bucket_width`, and pick a short, recent range such as one day. This works on the Claude API and on Claude Models on Google Cloud (Anthropic managed). The API is in beta, so look up the beta header and credentials it requires.

Each user profile (one end customer) that had usage gets a row. An extra row with a `null` `user_profile_id` holds the usage that named no profile. Page through the entire report, add up `requests` over all rows, and compare the `null` row's `requests` with that total.